# Questions and Answers: Cache Misses and Rejections After a Claude API Prompt Release

**We only trimmed the system prompt. Why are live sessions affected?**
Moving content out of `system` or `tools` changes what an ongoing conversation sends, so it counts as an edit. Those conversations take one cold prompt cache miss. Where the preserved-thinking check is enforced, they are also rejected until their thinking blocks are dropped.

**What is the preserved-thinking check?**
On Claude models that run it, every thinking block is tied to the conversation it came from. Altering `system`, `tools` or a past message invalidates that reasoning along with the cache. The list of checked models and the result of a failed check change across releases, so read them at `https://platform.claude.com/docs/en/build-with-claude/preserved-thinking/prefix-checks.md`.

**How should the release have gone out?**
Conversations already under way should have kept receiving their stored `system` and `tools` bytes, with only new conversations getting the revised ones. More generally, hold both fields constant per session and only append to `messages`.

**Can the API drop the bad blocks instead of rejecting?**
Yes, as an opt-in. A request field enables it, and a beta header is required both for that field and for the list of dropped blocks in the response.

**Does dropping cost anything?**
The dropped blocks themselves go unbilled. The total for the session can still rise, because the model may reason again to reconstruct what was lost.

**Cache reads stay low on new conversations. Is the release still to blame?**
Possibly not. If most input is unique to each request, it can never cache, and concurrent batch requests produce misses of their own. Neither is a cache-breaker, and neither can be fixed.